**Which EFS status values belong to which level**

Enterprise Frontier Safeguards (EFS) status on a Claude Platform user profile is reported at two levels. The values `pending` and `rejected` describe the customer as a whole, `inactive` describes an individual feature, and `active` can appear at either level. The three-value status for the customer (`pending`, `active`, `rejected`) is `programs.efs.status`. The two-value statuses (`active`, `inactive`), which show what the approval covers, sit on each feature under `programs.efs.features`.